**ClaudeForFoundationModels**

`ClaudeForFoundationModels`, also called Claude for Foundation Models, is Anthropic's Swift package for using Claude as a server-side language model through Apple's Foundation Models framework. It conforms Claude to the framework's `LanguageModel` protocol. An app therefore drives Claude with `LanguageModelSession`, the same API it uses for Apple's on-device model, and `respond(to:)`, streaming, guided generation and tool calling all work the same way. The package is in beta and targets the server-side language model API introduced in the OS 27 betas, so its APIs may change before general availability.